# Questions from a team calling the Claude API without an SDK

**Our service is written in a language that Anthropic doesn't publish an SDK for. Can we still use Claude?**

Yes. The Claude API accepts raw HTTP requests, and raw HTTP is the route for any language that has no official Anthropic SDK. It also suits a developer who needs the plain request itself. cURL is a convenient way to prove out the request before translating it into your language's HTTP client.

**Where does the API key go?**

Put it in an environment variable, then pass it in the `x-api-key` header:

```bash
export ANTHROPIC_API_KEY="your-api-key"
```

**What URL do we call, and with which headers?**

The Messages API lives at `https://api.anthropic.com/v1/messages`. A request to it carries three headers:

- `Content-Type: application/json`
- `x-api-key: $ANTHROPIC_API_KEY`
- `anthropic-version: 2026-10-21`

**What belongs in the body of a basic, non-streaming request?**

The JSON body has three fields: `model`, `max_tokens` and `messages`. The last one is an array of objects that each have a `role` and a `content`. In cURL, the body follows the `-d` flag.

**Can we see all of it together?**

This call asks `claude-opus-5-6` one question:

```bash
curl https://api.anthropic.com/v1/messages \
  -H "Content-Type: application/json" \
  -H "x-api-key: $ANTHROPIC_API_KEY" \
  -H "anthropic-version: 2026-10-21" \
  -d '{
    "model": "claude-opus-5-6",
    "max_tokens": 16000,
    "messages": [
      {"role": "user", "content": "What is the capital of France?"}
    ]
  }'
```

Your own client needs to reproduce the same URL, the same three headers and the same JSON body.